`/one-pager`, `/ic-memo`, and `/source` are among the Skills that the financial services plugins add to Cowork. Each takes a different input:

```
/one-pager [company]
/ic-memo [project name]
/source [criteria]
```

`/one-pager` creates a one-page company profile, `/ic-memo` drafts an investment committee memo, and `/source` sources deals based on the criteria given. A qualified professional should always review AI-generated financial analysis before it is used in decision-making.